An attempt to connect the team's own encryption key was turned down at a subtitle editing service on Claude Platform. The engineer rechecks the key itself twice before looking at anything else.

Two prerequisites sit outside the key. Before attaching a customer-managed encryption key (CMEK), an organization should have the Compliance API turned on and should have Anthropic's approval for Access Transparency, the capability that records human access to customer content by Anthropic personnel. If either one is missing, Anthropic can refuse to attach the key.

The engineer's checklist before retrying is short:

1. Turn on the Compliance API.
2. Confirm the Access Transparency approval. Enterprise Frontier Safeguards and Enterprise Data Controls include it; without them, ask the Anthropic account representative.
3. Attach the key once both are in place.